A freelance consultant has half an hour free before a call with a client who runs a job board. He would like to run Anthropic's example of enforcing a written content policy with Claude, but he needs to know whether it will finish in time and what it will cost him.

The README for the content policy enforcement cookbook, in `capabilities/content_moderation` of the claude-cookbooks repository, gives both estimates. A default run of the notebook, `guide.ipynb`, takes about 10 to 15 minutes and costs on the order of a dollar.

Those figures describe the default run, in which the evaluation cell checks only 2 samples per domain. Setting `RUN_FULL_EVAL=1` produces the full table, and the estimate doesn't cover that case. If he only wants to see results, the notebook is fully executed, so its outputs can be read without running anything.